**The retirement of Claude 1 and Claude Instant**

Two early families of Claude models, Claude 1 and Claude Instant, left the Claude API together. Anthropic told developers who were using them about the coming retirement on September 4, 2024, and the retirement took effect on November 6, 2024. In Anthropic's model lifecycle, "retired" is the final state: the model is no longer available, and a request that names it fails.

Seven model IDs were covered. Four belonged to Claude 1:

- `claude-1.0`
- `claude-1.1`
- `claude-1.2`
- `claude-1.3`

Three belonged to Claude Instant:

- `claude-instant-1.0`
- `claude-instant-1.1`
- `claude-instant-1.2`

No version in either family was given a later date. The highest-numbered IDs, `claude-1.3` and `claude-instant-1.2`, stopped working on November 6, 2024, the same day as `claude-1.0` and `claude-instant-1.0`. A developer cannot keep an old application alive by switching from one Claude 1 version to another, or from Claude 1 to Claude Instant.

When Anthropic deprecates a model, it names a recommended replacement. Here a single model ID serves both families. Applications written for any Claude 1 version should move to `claude-haiku-4-5-20251001`, and applications written for any Claude Instant version are pointed to that same ID. A team that once used `claude-1.2` for one task and `claude-instant-1.1` for another therefore has one recommended target for both workloads. Anthropic suggests testing an application thoroughly on a replacement model, to measure how it performs on the application's own tasks.